**Approvals under the entry for public web pages**

The `allowedEgressHosts` entry `{ "host": "*", "tools": ["WebFetch"] }` (Claude Desktop 20.3155.0 or later on third-party, 3P) lets Web Fetch in the Claude tab open a page without asking if the user gave its address, Web Search found it, or a page Claude already read on the same site links to it. A page whose host another entry names opens unasked in every mode. For other pages, Auto mode leaves the decision to the safety classifier, usually with no question; Skip all approvals opens the page; any other mode asks first. An unattended scheduled run goes on without the page.